Halfway through setting up Voyage AI's text embedding model on AWS, a freelance developer building a recipe search tool gets stuck. Her deployment code needs an identifier for the package she just subscribed to, and she cannot tell where it comes from.

It appears at the end of the AWS Marketplace subscription flow, as the Claude Cookbooks embeddings guide explains. After accepting the offer, she selects *Continue to configuration* and chooses a region. The page then presents a value labeled Product Arn. This is the model package ARN, and it is required for creating a deployable model using Boto3. The region matters when copying: the guide says to take the ARN that corresponds to the selected region. With that value copied, the subscription step is complete, and she uses the ARN when she moves on to deploying the model package.